**The `/btw` command in Claude Code**

`/btw` is a built-in Claude Code command for side questions. It lets you ask something quick while Claude is actively working, and the work is not interrupted. The question has the full context of the conversation behind it, but two limits apply: it is single-turn, and it makes no tool calls.

```
> /btw what does the retry logic do?
```